Pricing, a page of the Claude Platform docs at platform.claude.com/docs/en/about-claude/pricing, holds complete pricing for Claude, with batch discounts and prompt caching rates included. Base prices are quoted per MTok, meaning one million tokens; Claude Sonnet 5.6, for example, costs $2 per input MTok and $10 per output MTok. The price of a cache read differs by model, so the rate has to be looked up for the specific model in use.